**Wrong account, or an unwanted reconnect**

Before rolling out automatic connector sign-in at an architecture firm, Lena has two worries: an employee could end up connected under someone else's account, and a designer who turned a server off might find it back on.

Claude Desktop 20.10192.0 or later handles both for managed MCP servers set to **Bring your own client**, whether she uses **Auto-connect** or **Auto-connect with your identity provider**. It keeps the sign-in only if the account has the user name or email address of the person signed in to Claude Desktop. It also doesn't sign a user in to a server that the user disconnected or switched off.

One exception applies: **Auto-connect** skips the name check where Claude Desktop doesn't know who the user is, for example when the organization uses an API key, a credential helper, or AWS sign-in for the model provider.